The reuse audit in the `/claude-api build-eval` workflow checks an existing eval set for a Claude application before anyone decides how much of it to keep. It covers the cases, the runner that executes the app, and the grader that scores outputs. Two questions go directly to the eval's owner and are not inferred. One is whether the inputs still represent real traffic. The other is the origin of the expected outputs: human-written, human-verified, or produced by a model, and if so which model.